**On Claude Haiku 5.5, late async results seem to get ignored when I bundle them with the user's next message. I thought putting them together was the correct pattern?**

It's the general pattern for async tools on the Claude API: after Claude ends its turn, a ready result goes before the user's text in the same message. Claude Haiku 5.5, however, disregards a late result more often when the user's text shares the message with it.

For that model, split the delivery into two steps. First send a request whose new `user` message holds the late result, meaning the `tool_result` for the call you earlier answered as running. Wait for Claude's response. Then send the user's text in the next request.